A freelancer is about to drop a feature because her AI assistant said it would not fit before the deadline. Alexis Chapellier, who built Wrench Board and won second place in Anthropic's Built with Opus 4.7 Claude Code hackathon, advised builders to go deep in the brainstorm and push back on the model. "During the hackathon, Claude told me several times that this or that wouldn't fit in the time available. In reality, I had plenty of time," he said. "You have to know how to tell it, I'm going to try anyway."

For the brainstorm he uses Superpowers, a skills framework integrated into Claude that structures the brainstorm-then-plan steps, and he sometimes runs brainstorms in parallel. He starts in Claude Design, then hands off to Claude Code using the built-in button that shares the project directly.